A CI pipeline, a server or a container that calls the Claude API through the `ant` CLI is a non-interactive workload. Interactive sign-in with `ant auth login` runs an OAuth flow against the Claude Console and is meant for a developer's own machine, so it doesn't fit these cases. Claude Platform's feature for authenticating such workloads without interaction is Workload Identity Federation (WIF).